**Sharing annotations between the two Ruby weather tools**

*Q: In the Ruby MCP weather tutorial, do `get_alerts` and `get_forecast` each need their own annotation settings? Seems repetitive.*

A: They share one constant. Annotations are hints to the host about how a tool behaves, and both tools behave alike: they only read data, and they read it from an outside service, the National Weather Service (NWS) API. The Ruby server defines the values once:

```ruby
WEATHER_TOOL_ANNOTATIONS = {
  read_only_hint: true,
  destructive_hint: false,
  idempotent_hint: true,
  open_world_hint: true
}.freeze
```

A tool class then applies them with a double splat:

```ruby
annotations(**WEATHER_TOOL_ANNOTATIONS)
```

All four are spelled out because the `mcp` gem sends every hint, and its defaults (destructive, not idempotent) fit a tool that writes.